**Q: Does Windsor.ai in Claude offer the same controls for TikTok Ads and LinkedIn Ads?**

Not quite. The Windsor.ai plugin listing in the Claude marketplace groups five platforms together: LinkedIn Ads, TikTok Ads, Microsoft Ads, Amazon Ads and ChatGPT Ads. On all five, the plugin can pause or enable and set budgets. LinkedIn Ads gets more than the other four, because the plugin also covers its targeting, schedules and ads built from existing posts. For TikTok Ads, the listed changes are only pausing, enabling and setting budgets. Claude asks the user to confirm each change before it runs, according to the listing.